After connecting an MCP server for the parish calendar, a developer finds that his volunteer-rota assistant never asks anyone about calendar calls that pause, though prompts for his own `notify_volunteer` function work.

His client is the simple Python streaming loop for custom tools in Claude Managed Agents (beta). Under the `auto` permission policy a call can pause for approval, but the only tool event this loop matches is the custom one:

```python
match event.type:
    case "agent.custom_tool_use":
        ...  # handles "allow" and "ask"
```

Built-in tools and MCP tools are not covered, so the loop needs an added `ask` branch for them, meaning a branch that answers a paused call with allow or deny. The other tool event types are `agent.tool_use` and `agent.mcp_tool_use`. When nobody is watching the run, the answer should be `deny`, and the client should never answer `allow` to every paused call.